Two complaints reach the developer of a tabletop-campaign writing tool on the same day. A service cannot authenticate with its API key, and a colleague cannot open the Claude Console. Both roles have this statement, which looks as if it allows everything:

```json
{
  "Effect": "Allow",
  "Action": "aws-external-anthropic:*",
  "Resource": "arn:aws:aws-external-anthropic:us-west-2:123456789012:workspace/wrkspc_01AbCdEf23GhIj"
}
```

The failures share a cause. On Claude Platform on AWS, API key authentication requires the IAM action `CallWithBearerToken`, and opening the Claude Console requires `AssumeConsole`. Neither binds to a workspace ARN, so a statement scoped to one workspace grants neither, wildcard or not.

For the service, add a separate `Allow` statement for `aws-external-anthropic:CallWithBearerToken` with `Resource: "*"`. The colleague's case is different: a role limited to one workspace should not have `AssumeConsole`.